# How Claude API keys leak and what a leak costs

An API key is the credential that gives an application access to the Claude API. It works as a digital key to a Claude Console account, and the closest everyday comparison is a credit card number: whoever gets hold of the key and uses it runs up charges that fall on the account owner.

One of the most frequent causes of leaks is accidental exposure. Developers commit a plaintext key to a public GitHub repository without noticing, or they type it into a third-party tool.

Third-party tools deserve particular thought. Uploading a key to a web-based IDE, a cloud provider or a CI/CD platform gives the developer of that tool access to the Claude Console account. A provider whose reputation the user does not trust should not receive the key. With any third-party provider, the key goes in as an encrypted secret and never directly into code or configuration files.

Sharing between people is ruled out as well. A key is kept as confidential as a personal password, and a person who needs the Claude API obtains a key of their own. The key stays out of public discussions, emails and support tickets, and this includes messages exchanged with Anthropic.

For public GitHub repositories there is an extra layer of protection. Anthropic takes part in GitHub's Secret scanning partner program, under which GitHub scans public repositories for exposed Claude API keys. GitHub notifies Anthropic immediately when it detects one. Anthropic then deactivates that key automatically to prevent abuse, and the affected user receives a detailed email about the incident.